**Why a project session is missing from a Compliance API listing**

If a session from Claude's new projects experience does not appear in a Claude Enterprise remote session listing, check three causes. It may predate Compliance API coverage of these projects for your organization; passing `project_ids[]` to `GET /v1/compliance/apps/sessions/remote` lists such sessions. It may be a run of the project's Claude Code scheduled task with its own session, which a listing without that filter leaves out. Or it may have begun before November 13, 2026, in which case it can be absent even when `project_ids[]` is set.